**Can we sign a new Claude Enterprise contract with cheaper Chat-only seats for most staff and Chat + Claude Code seats for the developers? A friend's company has that split.**

No. Chat and Chat + Claude Code are legacy seat types, and neither is offered on new Enterprise contracts. They were two differently priced seats on usage-based Enterprise plans, and they remain only in organizations that were provisioned with them before the transition to the single Enterprise seat. Your friend's company is presumably one of those, and its plan will move to the single seat at its next contract renewal. A contract signed now uses the single Enterprise seat for everyone.